**Four abilities and two optimizations on one checklist**

For a school-timetable builder, Amara lists what the assistant must do alone: open the room spreadsheets, look up public holiday dates online, run shell commands, and execute a scheduling script. Underneath she adds two chores that she dreads: avoiding reprocessing the same long instructions, and keeping a lengthy run's history manageable.

Claude Managed Agents, currently in beta, covers the top half of her list directly. It runs Claude as an autonomous agent in a fully managed environment where Claude can read files, browse the web, run commands and run code securely.

The bottom half belongs to the harness, the pre-built layer that drives the agent. It has built-in support for prompt caching, compaction and other performance optimizations. Amara defines an agent with her model, prompt and tools, picks an environment, and starts a session with the timetable request as a user event.